**Annotated snippet: a Python pre-flight check for four Claude models**

This helper catches 400 errors before a Claude API request is sent. It covers Claude Opus 4.6, Sonnet 4.6, Opus 4.5 and Haiku 4.5, whose sampling rules change with thinking. All four run with thinking off when the `thinking` field is absent.

```python
def check(body, api_version, clears_thinking_blocks):
    on = body.get("thinking", {}).get("type") in ("adaptive", "enabled")
    if clears_thinking_blocks and not on:
        return "thinking block clearing needs thinking on"
    if api_version == "2026-10-21":
        if {"temperature", "top_p", "top_k"} & body.keys():
            return "no sampling parameters"
        return None
    # 2023-06-01
    if "temperature" in body and "top_p" in body:
        return "send one, not both"
    if on:
        if body.get("temperature", 1) != 1:
            return "temperature must be 1"
        if "top_p" in body and not 0.95 <= body["top_p"] <= 1:
            return "top_p must be 0.95-1"
        if "top_k" in body:
            return "no top_k with thinking"
    return None
```

The first test reflects `context_management`: thinking block clearing fails with a 400 error if thinking is off. Compaction needs no test, since with `compaction` or a `compact_20260112` edit the summary call inherits the request's `thinking` and stays within `max_tokens`.

The second test holds for every Claude model, because API version `2026-10-21` accepts none of the three sampling fields.

The pair test fires even at default values. The same prohibition covers Claude 4.7 and later models and Claude Mythos Preview. `top_k` isn't part of it and may join either field where it's accepted.

The helper skips the thinking-off ranges on `2023-06-01`, which are 0–1 for `temperature`, 0–1 for `top_p` and 0 or more for `top_k`. Values outside those ranges also return a 400 error.